**Q: I saw Validity Engage in the Claude marketplace. Can it run my pre-send checks on a campaign, or is it just for looking things up?**

It is for looking things up. Validity Engage is a plugin listed in the Claude marketplace that connects Claude to Validity Engage, and it retrieves three kinds of data: Inbox placement, Deliverability, and Competitor Intelligence & Inspiration. The plugin is read-only, so Claude can fetch and show that data but cannot write anything back through it. Its listing also states that it does not currently support Pre-send QA, which means pre-send checks on a campaign are outside what the plugin offers for now.